**Q: I assume I can try OilPriceAPI in Claude without signing up for a key first. Right?**

A: Yes, with a limit. The Claude marketplace listing for "OilPriceAPI — Oil, Gas & Commodity Prices" says the plugin works instantly in demo mode, which requires no API key. The catch is that demo mode comes with a limited commodity set rather than the full coverage the listing advertises, which is live spot prices for Brent, WTI, natural gas, diesel, gasoline and 70+ commodities. To remove that limit, you need an API key from oilpriceapi.com. According to the listing, the key is free and "unlocks everything."